**We have a mixed fleet on one bootstrap server. If I add SSH client settings for the Windows machines, will the Macs and Linux desktops running Claude Desktop notice?**

Yes. The `sshTransport` and `sshClientPath` values that a bootstrap server or the Enterprise Admin Console delivers go to the macOS and Linux devices that it serves as well. There are two effects to plan for on those devices. Setting `sshTransport` to `builtin` switches them to Claude Desktop's built-in SSH client. A Windows path in `sshClientPath` causes their SSH connections to fail. With a bootstrap server, you avoid both by returning values intended for Windows only to Windows devices.